A "think harder" slider sits beside the chat box in a home-network troubleshooting app on Claude Opus 4.5. Users drag it mid-conversation when the router problem gets stubborn. The developer notices that the turn after each drag no longer benefits from the cached conversation history.

The slider changes `budget_tokens`, the token budget of extended thinking on the Messages API. Changing that budget between requests makes cached messages miss in prompt caching. The remedy is to keep one budget for a conversation. The app can read the slider when a chat begins, store the value with the session, and send the same setting on every turn:

```python
thinking={"type": "enabled", "budget_tokens": 8000}
```

A new slider position then applies to the next conversation. Extended thinking is a deprecated legacy feature that Claude 4.7 and later models reject with a 400 error.